Weeks of slow progress with other models gave way to finished, teammate-approved projects within a few days, by one customer's account, and the humans reviewing the resulting code had fewer comments. The same unnamed customer said they never had to correct a misread prompt, because the model grasped what each one intended. Anthropic's solutions page for AI agents carries this testimonial, which is about Claude Fable 5.2.